`renew-cert` is the setup subcommand that renews the server certificate in a Docker Compose deployment of MCP Tunnels (private beta). That certificate has a 90-day validity and must be renewed before it expires.

```shell
docker compose run --rm setup renew-cert --output=dir:/data
```

The MCP Gateway, the Anthropic-provided component that terminates the inner TLS layer and routes requests to MCP servers, polls the certificate file every 30 seconds. When the file changes, the gateway reloads it automatically.